**Moving a long multi-turn chat app off Claude Haiku 4.5 to Claude Sonnet 4.6. Old thinking gets dropped from context anyway, so it costs nothing on later turns, right?**

The dropping is how Claude Haiku 4.5 behaves, since it strips thinking blocks from earlier turns. Your target model handles them differently. Claude 4.6 and later models, Claude Sonnet 4.6 included, retain earlier thinking blocks in the context by default, and you pay for those blocks as input.

This matters whenever a move from extended thinking (`budget_tokens`) to adaptive thinking also involves a model change. Leaving Claude Haiku 4.5 for adaptive thinking always does, because that model has extended thinking only. Account for the retained blocks when you estimate context use and input billing for long conversations on the new model.